Dataproc is a plugin in the Claude marketplace on claude.com. Its listing describes its function in one line: "Manage Dataproc clusters and jobs." The plugin includes one listed component, a connector that is also named Dataproc, and the marketplace marks that connector as running on the user's computer. The listing is at claude.com/marketplace/plugins/dataproc and carries an "Add to Claude" button.